**Q: How do I get several agents working together in Claude Managed Agents? Is it something I pass when starting the session?**

The setting goes on the agent, the persisted configuration that sessions reference. In Claude Managed Agents (beta), set the `multiagent` field in this shape, filling in `subagents` with your own configuration:

```
multiagent: {type: "multiagent_20261001", subagents: {...}, workflows: {type: "enabled"}}
```

Pair it with a line in the system prompt that says when to start a run. A run here is a background workflow run, in which the agent runs many agents in phases. Your client will also meet two related concepts once agents are coordinating: session threads and cross-posted tool confirmations.